**Sent an enrollment link to the wrong customer. Can I kill it by making another?**

*I pasted a Verification Portal link for one Claude Platform user profile into the wrong chat. I've already generated a replacement.*

The replacement doesn't cancel it. Every call returns a fresh enrollment link, and links issued earlier keep working until their own `expires_at` time, about an hour after each was created. It isn't used up by a first visit either, since a link can be opened more than once before it expires.

During that window, anyone who has the URL can use it. That's the reason to deliver each link only to the end customer whose user profile it was made for.